**Where can I find working sample code from Zoom for Video SDK?**

The `build-zoom-video-sdk-app` skill in the Zoom plugin for Claude (anthropics/knowledge-work-plugins) lists official Zoom repositories, all under github.com/zoom. For the web, there is `videosdk-web-sample`, along with `videosdk-web` for the NPM package. Authentication is shown in `videosdk-auth-endpoint-sample`. The UI Toolkit, which the skill describes as pre-built React components, appears in `videosdk-zoom-ui-toolkit-web` and `videosdk-zoom-ui-toolkit-react-sample`. Next.js developers get `videosdk-nextjs-quickstart`, a telehealth example is in `VideoSDK-Web-Telehealth`, and Linux is represented by `videosdk-linux-raw-recording-sample`.